**`iter_content` in the Zoom plugin's Python recording download**

`response.iter_content(chunk_size=8192)` is the call that the partner-built Zoom plugin's API Architecture guide uses to write a Zoom recording to disk in chunks. The request is made with `requests.get`, carrying a Bearer token, `allow_redirects=True` and `stream=True`:

```python
import requests

response = requests.get(
    download_url,
    headers={'Authorization': f'Bearer {access_token}'},
    allow_redirects=True,
    stream=True
)

with open('recording.mp4', 'wb') as f:
    for chunk in response.iter_content(chunk_size=8192):
        f.write(chunk)
```

The guide's Node.js counterpart does not loop over chunks and reads the file with `await response.arrayBuffer()`.